Outcome definitions, multi-agent orchestration and skills are three capabilities of Claude Managed Agents. Outcome definitions come with evaluation hooks and with configuration for success criteria. Multi-agent orchestration includes composition patterns, sub-agent invocation and result handoff. Skills have a model that governs how they are packaged and how they are loaded.